A librarian who wrote a shelf-sorting script wants ready-made wording for the top of her file that lets anyone share it.

The appendix to the GNU General Public License version 3 (GPLv3), reproduced for FFmpeg 7.0.2 in THIRD_PARTY_NOTICES.md in Anthropic's anthropics/skills GitHub repository, supplies a sample notice. It opens with two lines to fill in:

```
<one line to give the program's name and a brief idea of what it does.>
Copyright (C) <year>  <name of author>
```

Next comes a statement that the program is free software, which can be redistributed and modified under "either version 3 of the License, or (at your option) any later version." A paragraph follows saying the program is distributed "WITHOUT ANY WARRANTY." The notice ends by pointing anyone who did not receive a copy of the license to https://www.gnu.org/licenses/.